**Building headers for a `tools/call` request in MCP Streamable HTTP**

`tools/call` is the Model Context Protocol (MCP) request that invokes a tool. When constructing it over HTTP in protocol version 2026-07-28, the client MUST:

1. Extract standard header values from the body, such as `method`, `params.name` and `params.uri`.
2. Append `Mcp-Method` and, if applicable, `Mcp-Name`.
3. Inspect the tool's `inputSchema` for properties marked `x-mcp-header` and read the value at each one's exact property path, omitting the header when no value is present.
4. Encode the values by the value encoding rules (string conversion, then Base64 where required).
5. Append `Mcp-Param-{Name}: {Value}`.